**Q: I've been treating the `web_search` and `web_fetch` configs in Claude Managed Agents as the same shape. Is anything different about the search one?**

They overlap but aren't identical. The `web_search` config has `type` and `name` set to `"web_search"`, a boolean `enabled`, and a `permission_policy`. Like `web_fetch`, it can carry `allowed_domains` and `blocked_domains`, each an optional array of strings.

Its own extra field is `user_location`, which is optional and holds a `BetaManagedAgentsUserLocation` or null. Meanwhile `url_sources` and `max_content_tokens` belong to the `web_fetch` config, so a single shared type would be inaccurate. Both objects appear in the `configs` array of the `agent_toolset_20260401` toolset in the agent returned by Create Agent (`POST /v1/agents`, beta, header `anthropic-beta: managed-agents-2026-04-01`).